**Q: As an org owner in Claude for Government, I want to see who our heaviest users are, and I also want to change which products everybody gets. Same place?**

Both are in the Claude for Government organization admin portal, on different pages. **Analytics** is for reviewing requests, tokens and top users over time across your organization, so that is where you find your heaviest users. **Config** is for adjusting product settings, such as which products members get.

Settings on the Config page are for everyone in your organization. To check a single person's usage, or change that person's role or seat tier, go to the Users page instead.